**What does a good support conversation with Claude look like from start to finish? A concrete example would help me write my own.**

Anthropic's customer support guide for Claude Platform outlines an ideal chat for a car insurance company. The customer opens the chat and Claude gives a warm greeting. Asked about insuring a new electric car, Claude supplies relevant coverage information, then answers questions on needs unique to electric vehicle insurance accurately, with links to sources. If the customer wanders into something unrelated to insurance or cars, Claude explains that it doesn't discuss unrelated topics and steers back to car insurance. After the quote step, Claude handles follow-up questions as needed, guides the customer to the next steps in the insurance process, and closes out the conversation.